For its query string library, the anthropics/anthropic-sdk-typescript repository on GitHub carries vendored code, a copy of another project stored in its own tree. The lineage begins with qs, the library at ljharb/qs, which was rewritten in TypeScript as neoqs at PuruVJ/neoqs. A vendored version of that rewrite lives in `src/internal/qs`. The README of the parent directory, `src/internal`, says that the modules there "are not part of this package's public API and will change between releases", and that statement covers the vendored neoqs code as well.